`perf_fields` and `metrics` are optional overrides in a hill-climbing `_state.json`. Without them, the report on a Claude-powered app's eval rounds infers its metrics and perf columns from the data. Order matters in `metrics`: for an eval with several metrics, the headline is the first entry of kind `binary`, or `metrics[0]` if none is binary. Here `pass` is the headline although it is listed second:

```json
"metrics": [
  {"id": "quality", "kind": "judge"},
  {"id": "pass", "kind": "binary", "label": "Pass"}
],
"perf_fields": [
  {"id": "latency_s", "label": "Latency", "unit": "s"}
]
```